Once credentials, the token server, the customer SDK and the agent view are working, three further tasks are suggested for a Zoom collaborative browsing integration. A developer can configure privacy masking, can set up annotations, and can implement the feature called Bring Your Own PIN. These appear under the "Next Steps" heading of the get-started guide for the Zoom Cobrowse SDK, part of the cobrowse-sdk skill in the Zoom plugin for Claude.